Bash sandboxing in Claude Code has a prerequisite on Linux and WSL2: two packages must be installed first. After they are in place, you run `/sandbox` in Claude Code and choose a sandbox mode to turn the feature on. The feature places operating system limits on the shell commands Claude runs, though it is not a security boundary. The "Set up Bash sandboxing" guide in the Claude Code docs walks through both the installation and the `/sandbox` step. On Windows, Bash sandboxing is available only by running Claude Code in WSL2, so the package requirement applies there too.